**Q: I'm new to this. If I build a Zoom RTMS bot, it shows up in the participant list like any other attendee, right?**

No, it does not. According to the RTMS bot guide in the partner-built Zoom plugin (part of Anthropic's anthropics/knowledge-work-plugins repository), RTMS bots do not appear in the meeting's participant list. RTMS means Real-Time Media Streams, and the guide describes these bots as invisible, read-only services. Rather than joining as an attendee, the bot subscribes to the meeting's media streams over WebSockets. That gives it access to audio, video, transcription, screen share and chat. Because it is read-only, it suits observing and transcribing rather than interacting with the meeting.